Preparing to roll back a drilling-log plugin, a mining company's developer sees that the older version has no security verdict at all and assumes the platform will refuse it.

The empty result is `content_scan: null` in the Claude Enterprise Plugins API. Content scanning is an organization setting in claude.ai. When it is on, newly stored versions are scanned (claude.ai exempts some) and the result appears in `content_scan`. A `null` value means that the version was never scanned, for example because it was stored before scanning was turned on.

The scan does not withhold such a version from members, and a request to make it the served version is allowed: `POST /v1/organizations/plugins/{plugin_id}` with `served_version_id` set to it, which also pins the plugin permanently. Scanning is not offered to organizations that use customer-managed encryption keys or zero data retention.